Finding security vulnerabilities, spotting code quality issues, and catching hardcoded secrets (credentials typed straight into source code) are the three jobs described for one code review agent in the Claude marketplace. That agent is offered as a plugin by DeepSource Corp under the name Autofix Bot, and the three detection categories come from its marketplace listing.